**I assumed `thread_unsupported_request` could only come back on follow-up turns, so my create call has no handler for it. Safe?**

Add one. On the Claude Messages API, a message thread (beta) request of either kind, create or continue, can fail with that code in `error.details.error_code`. The response is the same in both places: mark the conversation as unthreaded, resend the failed turn as an ordinary request with the full conversation and no `thread` field, and send every later turn that way too. Around the create call in Python, where `error_code(e)` is your function that reads that field from `e.body`:

```python
except anthropic.APIStatusError as e:
    if error_code(e) != "thread_unsupported_request":
        raise
    threaded = False
```

Check `threaded` before each turn so this conversation skips both thread request types from then on.